A developer at a clinic-scheduling startup would like Claude to chain many lookups together in a program. Her appointment lookup, though, runs in her own application, and she can't see how code in a remote sandbox would get its results.

Programmatic tool calling (PTC) on the Claude API handles this case. With PTC, Claude writes a script that calls tools as functions, and the script runs in the Anthropic-hosted code execution container. When the script reaches a tool call, three things happen:

1. The container pauses.
2. The call is executed, either client-side or server-side.
3. The result returns to the running code, not to Claude's context.

Her appointment lookup can therefore stay client-side, executed by her application. The appointment data goes to the script, and Claude receives only the script's final output.